Nadia is organizing a trip to her cousin's wedding, and by late evening her browser holds a row of tabs: several airline sites, a few hotel pages, and a fare she can no longer find. She wonders whether she could do the whole comparison by talking it through instead of clicking back and forth.

The Claude marketplace lists a plugin for this purpose called eDreams, at claude.com/marketplace/plugins/edreams, under the short description "Find flights and hotels." According to its listing, eDreams helps a person search and compare flights and hotels in one place, through a simple conversation, so that comparing dozens of tabs is no longer needed. Both parts of Nadia's trip, the flight and the room, fall within what it covers. To start using it, she would open the listing and choose the "Add to Claude" button.